# Worked Example: From Customer Feedback to User Stories with Craft.io and Claude

Suppose a product manager keeps customer feedback in Craft.io, the product management platform listed in the Claude marketplace (claude.com/marketplace/plugins/craft-io). The integration links Claude directly to that person's Craft.io data across the end-to-end product lifecycle, which spans backlog, PRDs (product requirements documents), customer feedback, roadmaps and strategic OKRs (objectives and key results). The manager wants to turn recent feedback into a spec.

**Stage one: triage.** The manager asks Claude which themes recur in the feedback. This request belongs to the feedback triage capability, which the listing describes as submitting, updating and analyzing customer feedback in order to surface feature requests, cluster themes and connect insights directly to work items.

The Craft.io MCP (Model Context Protocol) server has two families of tools that concern feedback. For the feedback itself, they include `list_feedback_items`, `get_feedback_item`, `create_feedback`, `add_feedback_comment`, `bulk_update_feedback_items` and `bulk_manage_feedback_connections`. For feedback portals, they include `list_feedback_portals`, `get_portal_forms`, `get_portal_categories`, `get_portal_importances`, `get_portal_companies` and `get_portal_custom_fields`.

**Stage two: the spec.** Having chosen one theme, the manager asks Claude for a PRD and then for user stories. The specs capability covers both steps: it drafts PRDs and breaks them down into user stories. The listing says this drafting is done with full awareness of three inputs, namely the user's feedback, OKRs and existing work items. The customer feedback examined in the first stage is therefore one of the inputs to the second.